**Q: With adaptive thinking on, Claude picks when to reason. Do I have any say over how much it does?**

Yes, through the effort level. Adaptive thinking is the mode in which Claude determines when and how much to think, and in that mode effort influences both the frequency and the depth of thinking. At higher levels Claude thinks more readily and at greater length. At lower levels it can skip thinking entirely when a problem is simple. Where adaptive thinking is available, as on Claude Sonnet 5.5 where it is the default, effort is the recommended way to control thinking depth. In the Messages API you set it with `output_config.effort`. Remember that effort affects all response tokens, so text and tool calls change along with the thinking.